A teaching assistant preparing to help participants needs to know where the old tools, the instruction files, the tests and the sample stock data each live, and how to rebuild the data if someone damages it. The workshop is StockPilot, from Anthropic's Code with Claude 2026.

`agents/sandbox_tools.py` contains the 12 legacy tools and is uploaded into the sandbox as `./tools.py`, so it appears under that name there. `.claude/skills/` holds the 5 skill files, 400 lines in total. `evals/` contains the 12 tasks, their graders and the command-line tool that runs them. `data/` holds the simulated inventory CSVs, covering 250 SKUs. To regenerate those files, the assistant runs:

```bash
uv run seed
```